`auto` is a permission policy for tools in Claude Managed Agents (beta). While it is in effect, a tool call can pause and wait for your approval. The reply comes from your application: the event loop that streams the session's events is the code that answers the paused call. In the Java SDK (2.63.0 or later) the policy is built with `BetaManagedAgentsAutoPolicy.builder().build()` and passed to `.permissionPolicy(...)` on the agent toolset's default config.